`asyncTools` (Java, PHP) and `AsyncTools` (C#, Go) correspond to the `async_tools` field of a Claude Managed Agents (beta) scheduled deployment. Setting it to `{"type": "enabled"}` during create or update makes the sessions that the deployment starts run with async tools, which can add runtime and token costs to each run. The API checks the agent's models when the setting is turned on and when the agent changes while it is on. A model without async tool support causes a 400 error.